**Turning on the Agent Platform API for Claude**

An admin preparing a Google Cloud project for the Google managed Claude service switches on the Agent Platform API with two commands in gcloud, Google Cloud's command-line tool. The first selects the project, with the real project ID substituted:

```bash
gcloud config set project YOUR-PROJECT-ID
```

The second enables the API by its service name, `aiplatform.googleapis.com`:

```bash
gcloud services enable aiplatform.googleapis.com
```

A Claude model also has to be enabled in the project before calls work.